**How the OAuth client secret is sent, and where to see it**

An OAuth token endpoint may need no client authentication, may expect HTTP Basic authentication, or may expect client credentials in the POST body. A Managed Agents vault credential (beta) records these cases as `"none"`, `"client_secret_basic"` and `"client_secret_post"`. When the Claude API returns an `mcp_oauth` credential, it reveals the method and withholds the client secret. The method is the `type` value of `token_endpoint_auth`, found in the `refresh` object under `auth`.

```json
{
  "token_endpoint_auth": { "type": "client_secret_basic" }
}
```